**Failing closed on an empty setting**

An empty value from your configuration shouldn't leave Claude free to open any address. Anthropic's SDKs handle that case in the beta browser toolset by refusing every `navigate` to a URL when the URL policy option is `None` (Python) or `null` (TypeScript). For a Python driver class `MyBrowser`:

```python
browser = MyBrowser(backend, url_policy=None)  # every navigate to a URL is refused
```

TypeScript developers should note one gap: a lookup that yields `undefined` for `urlPolicy` counts as not passing the option, and the SDK then checks nothing.